**My product is a backend integration with no public website at all. Do I have to put up a placeholder page just to get our Linked billing app published? Anthropic invoices us for usage, if that matters.**

It matters, and you can skip the placeholder. When your organization has invoiced billing (Anthropic invoices it for API usage and it buys no prepaid credits), a Linked billing app can be published without a homepage. You also prove no domain, so you have no DNS record to add.

One prerequisite remains: set up client authentication first. Organizations without invoiced billing are in a different position, because their app's domain is the domain of its homepage, and a proven domain has to cover it. Linked billing is part of Claude Platform OAuth, currently a Beta Service.